# How to post `/code-review` findings to a pull request or merge request

Claude Code's `/code-review` can publish its findings where your team discusses the change. The flag and the form of the target depend on the host.

## GitHub, cloud review

1. Confirm that you run Claude Code v2.1.227 or later and that the pull request is on `github.com`.
2. Start ultrareview, the cloud review selected by the `ultra` argument, with `--post` and the PR number:

   ```text
   /code-review ultra --post 1234
   ```

3. In the launch dialog, the option to post the finished findings to the PR is already selected because of `--post`.

Keep the target to one word here. With `ultra`, Claude Code interprets a single word as a PR number or a base branch. A longer phrase that names neither becomes a note on the review, so `/code-review ultra check my auth changes` reviews the branch you are on and Claude relates its findings to that note.

## GitLab, review in your session

1. Confirm that you run Claude Code v2.1.257 or later.
2. Install `glab`, GitLab's CLI, which Claude Code uses for posting. Without it, Claude prints the findings in the terminal.
3. Pass `--comment` and identify the merge request by URL or by reference:

   ```text
   /code-review --comment !123
   ```

4. Shorten the target to a bare number or a branch name only if the checkout's origin is on `gitlab.com`. On a self-managed instance, Claude Code doesn't read those as merge requests, so stay with the URL or the `!123` form.

On GitLab the findings arrive as a single note. The same `--comment` flag on a GitHub pull request posts them as inline comments.